**We moved from one agent to a lead with helpers. Should we still budget for the big speedup from showing elapsed time?**

Budget for less. Anthropic added a time-matters sentence and a clock like `[elapsed 252s]` to a Claude Opus 5.5 team at `medium` effort on the Claude API. On the typical DRACO deep-research task, the team took 17% less time at a 20% lower cost and scored 1.6 points lower; a single agent saved 47% of its time. On the typical HLE (Humanity's Last Exam) question, team time moved by 3% or less, with no clear score change.

The team started from a faster baseline. Without the changes, it already took about half the single agent's time on the typical DRACO task, scoring 3.3 points lower. Its lead rarely started helpers.